Finding no API credits in settings is what an ineligible subscriber experiences, for instance a new subscriber three days into a Claude Max plan. The eligibility conditions for the Claude API credits included with Max, Ultra, and Team plans are an active plan in good standing and, for new subscribers, 7 days on an eligible plan. If a subscriber thinks those conditions are met but the credits still don't appear, contacting support is the next step.